A developer of a plugin marketplace scans large code submissions with Claude Sonnet 5.5 helpers and is debating which model should direct them. On Claude Managed Agents that directing model is the orchestrator, and the helpers are subagents.

With Sonnet 5.5 subagents, the orchestrator choice mattered little in Anthropic's internal defect-search benchmark, a 201-part Python corpus with 130 planted defects. With each orchestrator at `high` effort, mean F1 and cost per run were:

- Claude Opus 5.5: 0.831, $139
- Claude Fable 5.1: 0.825, $172
- Claude Fable 5.2: 0.833, $165

All three beat Claude Sonnet 5.5 working alone, which scored 0.760 for $103. Having an orchestrator raised the score, while picking a pricier one barely moved it. For similar work, Claude Opus 5.5 is the sensible first candidate, since it was the cheapest of the three at nearly the same score.